`anthropic[bedrock]` (Python), `@anthropic-ai/bedrock-sdk` (TypeScript), `Anthropic.Bedrock` (C#), `com.anthropic:anthropic-java-bedrock` (Java) and `anthropic --features bedrock` (Rust) are SDK packages for calling Claude on Amazon Bedrock. Each one serves both Bedrock integrations, `bedrock-mantle` and `bedrock-runtime`. Go has a separate path for each: `github.com/anthropics/anthropic-sdk-go/v2/bedrock` goes with `bedrock-mantle`, and `github.com/anthropics/anthropic-sdk-go/bedrock` goes with `bedrock-runtime`. The AWS SDK is a further option for `bedrock-runtime`.